`AUTO_APPROVE` and `COOKBOOK_MODEL` are two settings of the MongoDB Atlas cookbook for Claude Managed Agents. `AUTO_APPROVE=1` resolves the human-in-the-loop gate, the `requires_action` pause on risky calls, deterministically for CI. The Python notebook reads it this way:

```python
AUTO_APPROVE = os.getenv("AUTO_APPROVE", "").lower() in ("1", "true")
```

`COOKBOOK_MODEL` overrides the model that the agent uses, which is `claude-haiku-5-5` by default.